Outbound email to business prospects involves finding leads, confirming their work addresses, sending a sequence of messages, and then dealing with the replies. A plugin on the Claude marketplace covers each of these steps according to its listing, sending from the user's own Gmail or Outlook account and holding every email, by default, until the user approves it. That plugin is Meerko, described there as "the open-source outbound engine", and its page is claude.com/marketplace/plugins/meerko.